Suppose a team can share its application's `usage` logs or its monthly Claude API bill total, but no usage and cost reports. A dollar saving should then not be presented as the finding. Any dollar amount goes in parentheses and is tied to the team's own number, like "(~ $Y at your reported $X/mo)", since it is just arithmetic on what they reported. What the report actually asserts for each cost lever is a ceiling stated as a percentage of the current bill.